The commitment duration is the part of a Claude API Priority Tier commitment that sets how long an organization's prioritized capacity lasts. It is one of four lengths: 1 month, 3 months, 6 months, or 12 months. Priority Tier is the service tier whose requests the API handles ahead of all others. Anthropic no longer sells these commitments, and existing holders can use Priority Tier until their contract end date.